**Support reply: four errors after installing `anthropic` 2.0.0**

Thanks for sending the logs. All four errors trace to one change in the Anthropic Python SDK v2: `anthropic.types.MessageParam`, a single `TypedDict` in v1, is now a union of role types, and so is `anthropic.types.beta.BetaMessageParam`.

**The `TypeError` on startup.** Your class inherits from `BetaMessageParam`. Neither union can be subclassed, so inherit from a role type such as `BetaUserMessageParam` (or `UserMessageParam` outside beta). The next crash would have been `MessageParam(role="user", content="Hello")`, because calling the union raises the same exception. Write this:

```python
message: MessageParam = {"role": "user", "content": "Hello"}
```

The other three come from your type checker and don't affect execution.

**The return value of `make_turn`.** It takes `role: Literal["user", "assistant"]` and returns `{"role": role, "content": text}`. No type in the union fits a dict whose role could be either, so spell the role out per branch:

```python
def make_turn(role: Literal["user", "assistant"], text: str) -> MessageParam:
    if role == "user":
        return {"role": "user", "content": text}
    return {"role": "assistant", "content": text}
```

**`output_config` on a user message.** This one is specific to `BetaMessageParam`. Both `output_config` and `clear_at` are keys of `BetaSystemMessageParam`, so user and assistant messages can't have them.

**pyright on `message["content"]`.** Also beta only: a system message may omit `content`. Use `message.get("content")`, or first confirm that `message["role"]` is not `"system"`.